**How to Request and Use a Playground**

These steps cover the Playground plugin from the Claude marketplace, which generates interactive HTML explorers called playgrounds.

**Step 1: Invoke the skill.** Type `/playground` and follow it with what you want to explore. The plugin's listing suggests prompts like these four:

- "create a playground for button design styles"
- "build a SQL query explorer for my users table"
- "make an interactive concept map for machine learning fundamentals"
- "create a diff review tool for my PR changes"

The first of them, written as a full invocation, looks like this:

```
/playground create a playground for button design styles
```

**Step 2: Look over the result.** The plugin produces one HTML file. Its CSS and JavaScript are all inline, which means no external dependencies are required.

**Step 3: Adjust the controls.** The playground comes in a dark theme, with sensible defaults already set and 3–5 named presets to pick from. Each change to a control shows up instantly in the live preview.

**Step 4: Copy the prompt.** Alongside the controls and the preview, the playground has a prompt output with a one-click copy button. That output is phrased in qualitative, human-readable language and is not a raw value dump, so you can paste it directly into Claude or another tool.